The interview step of the context document exercise in Claude Academy's AI Fluency for K-12 Educators course gathers material for a reusable document that gives AI context about an educator. The educator opens a conversation with AI, says they are an educator building a context document for future AI collaborations, and shares the notes on values they wrote beforehand. They then ask the AI to interview them about their role, students, constraints, goals and the values that should guide their AI use. The exchange stays conversational and must not include any student-identifying details.